**Prompt caching on the Claude Messages API: where does the marker go?**

Put `cache_control` on the last block of the stable prefix. The stable prefix is the opening part of your prompt that stays the same from one request to the next, so the marker sits where that unchanging part ends. If it spans several blocks, choose the final one, not the first. In this body fragment the prefix is two system text blocks, and the second carries the marker:

```json
"system": [
  {"type": "text", "text": "<shared instructions...>"},
  {"type": "text", "text": "<large shared prompt...>", "cache_control": {"type": "ephemeral"}}
],
"messages": [{"role": "user", "content": "Summarize the key points"}]
```

The user message, which is the part that varies here, comes after the marked block and has no marker.